Before compressing a long conversation, Claude can be asked to work through what matters in it: the user's original request in exact phrasing, which actions succeeded, which failed and why, any corrections or redirections from the user, the work active at the end, tasks still incomplete or pending, and the IDs, paths, values and names that must survive compression. The Claude Cookbook's January 2026 session memory compaction recipe, set up with `claude-sonnet-4-6`, requests this analysis in `<think>...</think>` tags as the first step of its session memory prompt, `SESSION_MEMORY_PROMPT`.